Whether the agent skills in anthropics/k12-teacher-skills need any setup depends on where they are used, and there are two options. Loading the plugin or the skills by hand is necessary in most settings, Claude Code being one example. The option that needs no extra install, because the skills are already in place for the account holder, is a Claude for Teachers account.